**Q: I was about to parse `git remote` output in my Claude Code status line script to show owner/repo. Is there a shortcut?**

Claude Code already parses it for you. The JSON on your script's stdin includes `workspace.repo.host`, `workspace.repo.owner` and `workspace.repo.name`, all taken from the `origin` remote:

```json
{
  "workspace": {
    "repo": {
      "host": "github.com",
      "owner": "anthropics",
      "name": "claude-code"
    }
  }
}
```

There are two cases to plan for. The fields are absent outside a git repository and also when no `origin` remote is configured. And for a gitlab.com project nested in subgroups, `owner` is the full namespace path with slashes, such as `"group/subgroup"`, so don't assume it is a single word.